# What changes in the agent's behavior when orchestration mode is on

Orchestration mode is a session-level switch that a developer builds on the Claude API; no request parameter carries that name. In Anthropic's Python example, which runs `claude-opus-5-6` at effort `xhigh`, the model has two tools. One is Workflow, which fans subtasks out to parallel subagents. The other is the Anthropic-defined bash tool, executed locally with no sandbox.

The model learns the state of the switch from mode reminders. These travel as mid-conversation system messages, meaning entries with `"role": "system"` appended after a user turn, so the top-level `system` field and the cached prefix stay unchanged. Support for such messages depends on the model and platform.

While the mode is on, a substantive task is expected to pass through three stages on `claude-opus-5-6`:

1. **Scouting.** The model issues a few bash commands to look at the task.
2. **Dispatch.** It calls Workflow although the user never asked for a fan-out.
3. **Synthesis.** It merges what the subagents reported into a single final answer.

The sequence has an exception. A trivial or conversational request is answered by the model alone even when the mode is active, because the reminder text tells it to stay solo in those cases.

Leaving the mode does not require a new session. The example's agent loop class, `ModeAgent`, keeps the conversation, and the switch is flipped on the existing object:

```python
agent.set_mode(False)
print(agent.turn("Briefly summarize what you found above, no fan-out needed."))
```

The exit notice is delivered with that next user turn, and the Workflow tool returns to per-request opt-in. Since the script runs these two lines right after its first task, every execution shows a mode-on turn and then a mode-off turn.